**Three ways to decide where a chunk ends**

Length, layout or meaning can each determine how a document is cut up for Retrieval Augmented Generation (RAG) with Claude on Google Cloud's Vertex AI. Cutting text into equal-length strings is called size-based chunking. Following the document's own headers, paragraphs or sections is structure-based chunking. Using natural language processing (NLP) techniques to gather related sentences or sections together is semantic-based chunking. These are the three primary approaches, and all of them involve trade-offs.